`find_learning_components_from_standard` is a Learning Commons Knowledge Graph tool that appears as an optional call, intended for the teacher plan, in the math sequence of the `k12-lesson-differentiation` skill. It takes the identifier of the resolved standard:

```
find_learning_components_from_standard(caseIdentifierUUID)
```

Claude extracts up to 5 sub-skill descriptions from the result. They are used to verify the skill's rule R2, which requires all components to appear across all tiers of the differentiated lesson.